**Official Zoom Video SDK for Web sample repositories**

`videosdk-web-sample` is Zoom's web sample for the Zoom Video SDK for Web, at https://github.com/zoom/videosdk-web-sample. The Zoom plugin's video-sdk/web skill lists it first among six official sample repositories under github.com/zoom. The other five are `videosdk-react` (React SDK), `videosdk-nextjs-quickstart` (Next.js), `videosdk-vue-nuxt-quickstart` (Vue/Nuxt), `videosdk-auth-endpoint-sample` (auth endpoint) and `videosdk-zoom-ui-toolkit-react-sample` (UI Toolkit).